**How do I see which encryption keys and buckets one of my user profiles uses on Google Cloud?**

Call the Claude API's Get Google-Managed Data Controls endpoint. It returns the profile's encryption keys and storage buckets for Claude on Google Cloud's Agent Platform, together with the status of each region:

```
GET /v1/user_profiles/{user_profile_id}/providers/google/data_controls
anthropic-beta: google-managed-data-controls-2026-09-01
```

Replace `{user_profile_id}` with the ID of the user profile you want to inspect, which looks like `uprof_...`. That ID is the only path parameter. The endpoint is in beta, so the `anthropic-beta` header shown above has to go with the request. The response is a `BetaGoogleManagedDataControls` object.